**How long does the certificate in my Docker MCP tunnel last, and do I have to redo anything in the Console when it runs out?**

In the setup made by the `/create-docker-mcp-tunnel` command from the mcp-tunnels plugin, the server certificate is valid for 90 days. To renew it, re-sign it with the same certificate authority (CA) and replace `data/tls.crt` in your deployment directory. The CA you registered in the Claude Console doesn't change, so that registration stays as it is.

No restart is needed either. mcp-proxy, Anthropic's proxy container, polls for the certificate and reloads it. That is an exception: changes to the proxy's config file always need `docker compose restart mcp-proxy`.